"Do we need permission first?" asks the lead developer of a language-practice app, where slow replies break the rhythm of a mock conversation. She has already drafted an access request for the Claude API's quicker option.

That option is fast mode, selected with `speed: "fast"` on a request, and her draft may be unnecessary. Some Claude models have a default fast mode rate limit, and those models need no access request. The default covers only some models and only the usage tiers that qualify, so she should confirm both her model and her organization's tier. The Rate limits page of the Claude Console (`platform.claude.com/spending/rate-limits`) shows her limits. Fast mode is in research preview for Claude Opus 5, and Claude Platform on AWS doesn't offer it.